# Characters that Claude Code's tools reject

Some Claude Code tools inspect their arguments for characters that shouldn't be there. Two such checks cover null bytes in file tools and invisible characters in PowerShell commands.

## Null bytes

File systems and search tools can't accept a null byte (`\0`) in a path or pattern. Six tools check for one: Read, Write, Edit, NotebookEdit, Glob and Grep. The error identifies both the tool and the argument:

```text
Read file_path cannot contain null bytes (\0). Remove the null byte and try again.
```

Only that call fails. The error goes back to Claude as the tool's result and the turn carries on, which leaves you nothing to repair. Versions before v2.1.281 were harsher: a null byte in a Read, Write, Edit or NotebookEdit path ended the entire turn with an error naming `Path contains null bytes`, and the tool never ran.

## Invisible characters

The PowerShell tool won't run a command containing U+FEFF, the byte order mark, or U+180E, the Mongolian vowel separator. Its error offers three ways forward: delete the character, move the text that needs it into a file that the command reads, or spell the character out inside a double-quoted string:

```powershell
"$([char]0xFEFF)"
"$([char]0x180E)"
```

Who makes the correction depends on where the command came from. A command that Claude wrote needs nothing from you, since the error tells Claude how to rewrite it. A command in a skill or command file is different. There the error comes after the line `No shell command in <name> was run`, and the character has to be located in that file and removed.